**Q: Writing a `tool.call` hook for a Claude Code mod. Where are the tool's name and arguments, and what does `next(e)` trigger?**

The hook's second argument, the event `e`, carries both. `e.tool` is the tool's name, and the tool's arguments are fields of `e` itself. A Bash call has its shell command in `e.command`, and an Edit or Write call has its path in `e.file_path`.

Calling `next(e)` passes the event to the next handler, which may be another mod's hook. At the end of that chain, Claude Code runs the permission check and then the tool. Code placed before `next(e)` therefore runs ahead of both steps.

```javascript
on('tool.call', { tool: 'Bash' }, async ($, e, next) => {
  $.ui.log(e.tool + ': ' + e.command)
  return next(e)
})
```